**My understanding is that the Jotform connector for Claude only does surveys and quizzes. Is that the limit?**

No, the range is wider than that. Jotform's listing in the Claude marketplace says the connector can build surveys, research questionnaires, application and intake forms, request forms and lead generation forms. It also covers assessments, evaluation forms, feedback forms and quizzes. For events and transactions, it names registration forms, RSVP forms, appointment booking forms and order forms. The list closes with "and more," so those types are examples and not a complete catalog.